**Why can't I use "Delete encryption key" in the Claude Console? The only workspace with that key was archived months ago.**

The archived workspace is what blocks you. **Delete encryption key** in the Claude Console deletes the record that Claude keeps for a customer-managed encryption key (CMEK). It is possible only while no workspace uses the key, and archived workspaces count.

For a key that no workspace uses, the deletion is allowed, and it can't be undone. Remember what the action targets: the record in Claude that points to your key. The key itself lives in your key management service (KMS), and deleting it there is a separate action.